**Timeline: one spend cap, from first approval to unlinking**

This example follows a design studio that pays for a live app's Claude usage through Linked billing, a beta feature of Claude Platform OAuth. A spend cap is the monthly limit that the customer sets on what that app can bill.

**First approval.** The studio's Admin reads on the **How it works** screen that the studio pays for this usage at its own rates, and clicks **Continue**. On **Set a monthly spend limit**, the amount field is empty. The cap is given in whole US dollars, so she types 500. Once the connection is made, Anthropic emails the studio's Admin and Billing members.

**Spend reaches $400.** That is 80 percent of the $500 cap, and the same group of members gets an email about it.

**A second pass through approval.** Later the Admin goes through the approval page for the same app again. The field starts empty once more. She clicks **Continue without a limit** and confirms, assuming that this lifts the limit. It doesn't: the choice saves no new cap, so the $500 saved earlier for this app still applies. Had the studio never saved a cap for the app, its default cap would apply instead.

**Unlinking.** When the studio unlinks the app, Anthropic sends another email to its Admin and Billing members.

The cap behavior shown here is for a live app. Until an app is live, other cap rules apply, and behavior can also change during the beta.